With no channel chosen, Claude Code updates to the most recent release, both in the background and through `claude update`. Someone who prefers a version that is usually around a week old and avoids releases with major regressions can move to the `"stable"` channel, while `"latest"` names the default behavior. Except on Homebrew installs, where it has no effect, the settings key that holds this choice is `autoUpdatesChannel`:

```json
{
  "autoUpdatesChannel": "stable"
}
```